Writing grading criteria for a campsite-reservation agent has stalled. Each night the agent goes into a third-party support desk, closes resolved tickets and escalates the ones about flooded pitches. The developer keeps trying to describe a good final document and realizes the job leaves none behind.

That absence decides the matter. A scheduled deployment in Claude Managed Agents (beta, header `managed-agents-2026-04-01`) can begin each run with `user.define_outcome`, which pairs a deliverable with a rubric, or with `user.message`. A run whose work is changing records in outside systems, such as filing, escalating or closing tickets, starts with `user.message`, since the grader has no artifact to score. In Python:

```python
initial_events=[
    {
        "type": "user.message",
        "content": [{"type": "text", "text": "Close resolved tickets and escalate flooding reports."}],
    },
],
```

A run that produces a report, dataset or PR keeps its outcome instead.